**Q: Do I have to hand-write the definition of every Claude tool in Java? I already have classes with the right fields.**

Those classes can serve as the definitions. For tool use, where Claude outputs instructions for calling your functions, the Anthropic Java SDK derives a tool automatically from an arbitrary Java class. The class name in snake case becomes the tool name, and the fields become the parameters.

```java
@JsonClassDescription("Get the weather in a given location")
static class GetWeather {

    @JsonPropertyDescription("The city and state, e.g. San Francisco, CA")
    public String location;
}
```

This class yields a tool named `get_weather` whose parameter comes from the `location` field. Both annotations come from `com.fasterxml.jackson.annotation`. Add the tool to a request with `MessageCreateParams.Builder.addTool(Class<T>)`, and keep the class top-level or `static` nested.